The LSEG Connector, London Stock Exchange Group's listing in the Claude marketplace, counts `option_value` and `ir_swap` among its tools. It also lists a pair of volatility surface tools, one named for foreign exchange and one for equities:

```
option_value
ir_swap
fx_vol_surface
equity_vol_surface
```

Both volatility surface identifiers end in `_vol_surface`.